Omitting the advisor from an update does not get rid of it. On a Claude Managed Agents (beta) agent whose multiagent block is already of type `multiagent_20261001`, the advisor model that the primary thread consults survives any update that does not mention it. A developer who wants the agent to stop having an advisor must switch it off by name in the update:

```json
{"multiagent": {"type": "multiagent_20261001", "advisor": {"type": "disabled"}}}
```